**My Claude agent's final answer stopped mid-sentence, yet nothing reached my catch block. Did I swallow an exception somewhere?**

Probably not; there was no exception to swallow. When a turn in the TypeScript tool runner (`client.beta.messages.toolRunner`, beta) reaches `max_tokens` while writing only text, with no `tool_use` block in the message, the loop simply ends. The runner hands back the shortened text as the final message. To detect it, look at the stop reason after each streamed turn:

```typescript
const message = await messageStream.finalMessage();
if (message.stop_reason === "max_tokens") {
  console.error("reply was cut off");
}
```

A turn that hits `max_tokens` with a tool call in it is a different case. Its input may be incomplete even when it passes schema validation, so stop the loop before the runner executes the tool.